**Q: New to this. I click the Claude icon in PhpStorm and get "command not found". Doesn't the plugin include everything?**

No. The Claude Code plugin for JetBrains IDEs runs the `claude` command but doesn't bundle the CLI. First confirm that Claude Code is installed by running this in a terminal:

```bash
claude --version
```

Next, set the path in the plugin's **Claude command** setting under **Settings → Tools → Claude Code [Beta]**, for example `/usr/local/bin/claude`. If you use WSL, enter the WSL command format there instead, replacing `Ubuntu` with the name of your own distribution:

```text
wsl -d Ubuntu -- bash -lic "claude"
```